To spot declined requests, a content-tool developer searches his agent's replies for phrases like "I can't help". The search misses some and flags others wrongly.

The Claude Agent SDK result has a `stop_reason` field that says why the model stopped generating on its final turn. It is typed `string | null` in TypeScript and `str | None` in Python. Common values are `end_turn` (finished normally), `max_tokens` (hit the output token limit) and `refusal` (declined the request). He detects refusals with `stop_reason === "refusal"` in TypeScript or `stop_reason == "refusal"` in Python.

On error results that the loop produced, `stop_reason` carries the value from the last assistant response before the loop ended. The result that Claude Code synthesizes after a session crash carries `null`, so his code must accept an empty value.